The head of support at an online travel agency hears the same complaint from her staff: callers describe what is on their screen badly, and nobody wants to talk a stranded traveler through installing an add-on. She asks whether staff can watch the booking page live without the caller adding anything to the browser.

The Zoom Cobrowse SDK is built for this. According to the `zoom-cobrowse-sdk` skill in the Zoom plugin of Anthropic's knowledge-work-plugins repository, it is a JavaScript library for real-time co-browsing, meaning that a support agent sees the customer's browser activity live. It is pure JavaScript and needs no plugins or browser extensions. Her web team integrates the customer side into the agency's website through CDN or npm, so the traveler has no extension to install before the agent can follow along.